A coworking space's booking assistant has two parts: a web server that talks to Claude, and an agent that runs scripts in a hosted sandbox to reshuffle room reservations. A teammate heard that Claude "blocks some API calls now" and asks which part to inspect.

The part to inspect is the agent. These Claude API restrictions belong to Claude Managed Agents, a beta feature that uses the beta header `managed-agents-2026-04-01`. They concern where a call originates: a cloud sandbox configured with `limited` networking. The Claude API rejects some calls from those sandboxes with a 400, 403, or 404 error.

The developer should check whether the agent's sandbox uses `limited` networking and whether its scripts reach `api.anthropic.com` to call the Claude API. Affected calls keep working once they are moved out of the sandbox.